# Meeting reports and webinar reports compared

Zoom's report endpoints for meetings and for webinars have parallel granular OAuth scopes, as recorded in the `granular-scopes.md` reference of the Zoom plugin for Claude, a partner-built plugin in anthropics/knowledge-work-plugins. Every report scope there is a read scope of the form `report:read:<resource>`, and every one is listed with either an `:admin` or a `:master` ending. The names in the table below are therefore stems: a full scope looks like `report:read:webinar:admin`, since the Reports table includes no unsuffixed version.

| Report | Meeting stem | Webinar stem |
|---|---|---|
| Detail | `report:read:meeting` | `report:read:webinar` |
| Participants | `report:read:list_meeting_participants` | `report:read:list_webinar_participants` |
| Polls | `report:read:list_meeting_polls` | `report:read:list_webinar_polls` |
| Q&A | `report:read:meeting_qna` | `report:read:webinar_qna` |
| Survey | `report:read:meeting_survey` | `report:read:webinar_survey` |
| Activities | `report:read:meeting_activity_log` | none listed |

Five of the six rows match word for word once "meeting" is swapped for "webinar". Participant and poll reports carry a `list_` prefix on both sides, whereas detail, Q&A and survey reports do not. The meeting activities report has no webinar counterpart in the Reports table.

Two endpoints fall outside this pairing. "Get history meeting and webinar list" uses `report:read:list_history_meetings`, a stem that mentions only meetings although the endpoint name includes webinars. "Get upcoming events reports" uses `report:read:upcoming_meetings_webinars`, which names both.

A few reports are named for neither kind of event. Telephone reports take `report:read:telephone`, the operation logs report takes `report:read:operation_logs`, and the remote support report takes `report:read:remote_support`, again each with `:admin` or `:master`.